Switching off an agent's workflows does not make it acceptable as a subagent if it still carries a `multiagent` setting. Picture a developer on the Claude Managed Agents beta who adds a report-writing agent to a coordinator's roster (its list of callable agents), and the update comes back as a validation error. The report writer has `multiagent` set, so rostering it would allow a second layer of hand-offs. The same failure happens on create, and with either `multiagent` type. What the developer has hit is the depth limit: depth greater than 1 is invalid, since the session's coordinator alone delegates.